A medical librarian is cleaning up old bookmarks to state Medicaid manuals, and three of them misbehave. `STATES.md`, the scrape checklist kept by the fraud-detection skill in Anthropic's anthropics/healthcare repository, recorded what happened to each site.

Alaska's manuals.medicaidalaska.com returned NXDOMAIN, the DNS answer for a name that does not exist. Its content moved to the DHSS extranet, and the listed index is https://extranet-sp.dhss.alaska.gov/hcs/medicaidalaska/Provider/Sites/BillingManuals.html.

West Virginia's old dhhr.wv.gov/bms paths were dead. The policy manuals, about 40 numbered chapters, are indexed at https://bms.wv.gov/providers/policy-manuals.

Nevada's case is a redirect: dhcfp.nv.gov sends a 301 to nevadamedicaid.nv.gov. The librarian can replace the Alaska and West Virginia links and note Nevada's new host. All three rows report curl 200 with no login.